Knowing what to re-read before class is the result that one skill in the Law Student plugin is built to give. To get there, it forecasts which questions the professor is likely to ask in a cold-call (being called on in class), runs the student through them in Socratic question-and-answer fashion, and marks the places where the student's grasp is shaky. The plugin's Claude marketplace listing names this skill `cold-call-prep`.